**Q: I have a Zoom account ID, client ID and client secret, and I'm new to this. How do I turn those into an access token in Node.js?**

The `getZoomClient(accountId, clientId, clientSecret)` example in the Zoom Plugin's API Architecture reference does it with one POST to `https://zoom.us/oauth/token`. It base64-encodes `clientId:clientSecret` and sends the result in an `Authorization: Basic` header. The content type is `application/x-www-form-urlencoded`, and the body names the `account_credentials` grant along with your account ID:

```javascript
const credentials = Buffer.from(`${clientId}:${clientSecret}`).toString('base64');

const tokenRes = await fetch('https://zoom.us/oauth/token', {
  method: 'POST',
  headers: {
    'Authorization': `Basic ${credentials}`,
    'Content-Type': 'application/x-www-form-urlencoded'
  },
  body: `grant_type=account_credentials&account_id=${accountId}`
});

const tokenData = await tokenRes.json();
```

The token itself is then available as `tokenData.access_token`.